**Calling Add Workspace To Service Account with curl**

Add Workspace To Service Account, a beta Claude API method, can be called from the shell as shown here. The request adds the service account in `$SERVICE_ACCOUNT_ID` to a workspace with the `workspace_admin` role.

```bash
curl https://api.anthropic.com/v1/organizations/service_accounts/$SERVICE_ACCOUNT_ID/workspaces \
    -H 'Content-Type: application/json' \
    -H 'anthropic-version: 2026-10-21' \
    -H "Authorization: Bearer $ANTHROPIC_API_KEY" \
    -d '{
          "workspace_id": "workspace_id",
          "workspace_role": "workspace_admin"
        }'
```

Despite the variable name `$ANTHROPIC_API_KEY`, the bearer token must be an OAuth access token with the `org:admin` scope. Admin API keys are not accepted.